Kwame spends an afternoon having Claude Code reorganize a dozen files in his team's `.claude/` folder, and he has been approving the edits one at a time.

The folder is a protected path, so writes to it prompt in modes such as `default` (Manual mode) and `acceptEdits`. In permission modes that prompt, though, the prompt itself can offer a broader choice that lasts for the session:

- For the project's `.claude/` folder: **Yes, and allow Claude to edit files in this project's .claude folder for this session**
- For `~/.claude/`: **Yes, and allow Claude to edit files in its ~/.claude folder for this session**

When the first option appears, Kwame can choose it to cover the rest of the afternoon's session. An allow rule such as `Edit(.claude/**)` in a settings file is no substitute, because those rules don't pre-approve protected-path writes.